**Q: An admin wants to archive a quiet-looking workspace, but it's the default workspace of our Linked billing app. Worst case, we restore it?**

There is no restoring it. Archiving the default workspace can't be undone, and it revokes every OAuth token that runs in that workspace. In Linked billing (beta on Claude Platform), the default workspace is where requests made with customers' own access tokens run, so those are the tokens you would lose. From the moment one customer has linked, leave that workspace unarchived. To see which workspace it is, open the app's **Client authentication** tab in the Claude Console and look under the operator service account.